While browsing community Model Context Protocol (MCP) servers, a product designer named Ines thinks of a better way to organize search results. She considers sending the idea in, and she wonders whether she would be owed anything if it were adopted.

The Feedback clause of the Official MCP Registry Terms of Service covers her case. Nobody who uses the official MCP Registry (currently in preview) is obliged to provide feedback or suggestions, so Ines is free to keep the idea to herself.

If she does send it, the Registry's operators, and those they allow, may use the information without any obligation to her. This applies to suggestions about the Registry and equally to suggestions about the Model Context Protocol itself.